Three separate habits in a bookkeeping assistant's code alter past turns, and each one costs it Claude's earlier reasoning. The developer would like to clean up all three in an afternoon and ship a single commit.

Each habit is its own cause of prefix mismatch, the failure that occurs when the conversation before a replayed `thinking` block has changed since the Claude API produced that block. Causes fixed together in one diff cannot be attributed separately or reverted separately. If results improve, nobody knows which repair did it, and if one repair misbehaves, the others get rolled back with it.

The safer routine for preserved-thinking work is one cause per diff, re-measured each time. He fixes the first habit, measures again, records the outcome, and only then starts the second diff.